**How to update type signatures and constants for v2 of the Claude Ruby SDK**

Follow these steps if your Ruby project uses Sorbet or RBS and is moving to API version `2026-10-21`.

1. **Know what the name means now.** `Anthropic::MessageParam` is a union, a type that stands for any one of several classes. Its members are `Anthropic::UserMessageParam`, `Anthropic::AssistantMessageParam`, and `Anthropic::SystemMessageParam`. `Anthropic::Beta::BetaMessageParam` is a union of its own three classes.

2. **Leave hash messages alone.** A message written as a hash is the same in v2.

3. **Fix Sorbet signatures.** As a type, `Anthropic::MessageParam` no longer accepts an instance. Write `Anthropic::MessageParam::Variants` where any of the three classes is welcome, or `BetaMessageParam::Variants` in beta code. `MessageParam::OrHash` was removed, while each role class has an `OrHash` of its own.

4. **Fix RBS declarations.** A value declared as `Anthropic::MessageParam` exposes neither `role` nor `content`. Switch to the alias `Anthropic::Models::message_param`, or `Anthropic::Models::Beta::beta_message_param` for beta. Check existing uses too, because the alias used to describe the hash form of a message and now means the union of the three classes.

5. **Replace moved constants.** Use `MessageContentParam` for `MessageParam::Content`, or `SystemMessageParam::Content` when the message is a system message. Use `BetaMessageContentParam` for `BetaMessageParam::Content`, or `BetaSystemMessageParam::Content` for a system message. `BetaMessageParam::ClearAt` is now `BetaSystemMessageParam::ClearAt`. Names that begin with `Beta` live under `Anthropic::Beta`, and the rest live under `Anthropic`.

6. **Keep your `Role` references.** The `Role` enum modules remain in v2.